**MCP allowlist, denylist and `managed-mcp.json` in desktop app sessions**

The MCP allowlist and the `managed-mcp.json` file do not filter claude.ai connectors (MCP servers from claude.ai) when Claude Code runs in the Claude desktop app's local and SSH sessions, where the app delivers connectors in-process. The denylist is different: a denylist entry placed in managed settings can block a connector in those sessions, provided the app is Claude Desktop v19.9903.0 or later.